**We're on Claude Enterprise with several linked orgs. Do I need to enable the Compliance API in each one?**

No, once is enough. Enablement happens at the level of the parent organization, the one that centralizes identity for your tenant, and it cascades to every linked organization beneath it, both claude.ai and Claude Console ones. Normally the primary owner enables the Compliance API on the API settings page in claude.ai, found as **API** under **Organization settings**. The location and role change if your parent organization is enrolled in Centralized Management. In that case a parent organization owner enables it on the API keys page of admin.claude.com, at `admin.claude.com/api-keys`, instead of in claude.ai.